**Comparing the search and advertising tools in Abency**

Abency, a plugin in the Claude marketplace, links Claude to a marketing agency so that every brand the agency handles can be managed in natural language over one connection, with no dashboard to open. Three of its capabilities concern search and advertising, and each has its own group of tools with a shared name prefix.

| Capability | Prefix | Listed tools |
|---|---|---|
| Keyword research and SEO (search engine optimization) tracking | `keywords_` | `keywords_analyze_competitor`, `keywords_difficulty`, `keywords_for_site`, `keywords_generate_clusters` |
| Querying Google Search Console | `gsc_` | `gsc_keyword_positions`, `gsc_list_sites`, `gsc_search_analytics`, `gsc_top_queries` |
| Analyzing Google Ads and Meta Ads | `ads_` | `ads_ad_groups`, `ads_ads`, `ads_campaigns`, `ads_compare`, `ads_overview`, `ads_search_terms`, `ads_timeseries` |

The groups differ in size. Four tools are listed for keywords and four for Google Search Console, while the advertising group has seven.

They also differ in the outside services that are named. The Search Console capability is tied to one named service, Google Search Console. The advertising capability covers two platforms, Google Ads and Meta Ads. Keyword research and SEO tracking are described without naming a particular service.

One name can cause confusion. The tool `gsc_keyword_positions` mentions keywords, but its prefix places it with the Google Search Console tools. In the same way, `ads_search_terms` mentions search but sits among the advertising tools.